Trail notes, elevation tables and ranger reports for a whole mountain range go into one prompt at a hiking-atlas publisher. Claude then writes the atlas text, pausing and continuing several times. The team checked that its starting prompt was billed at the expected rate and priced the later requests the same way.

That estimate can be too low. With Resumable Messages, a beta feature for continuing a paused turn, the earlier output that the model sees on a resuming request is billed as input, so the prompt grows as the turn goes on. On some models, that earlier output can trigger long context pricing.

The team should size the later requests as the original material plus the atlas text written so far, and check how long context pricing applies to the model it uses. If its code resumes every pause, it can add up `usage` and stop at its own limit.